`scripts/orchestrate.py` in Anthropic's anthropics/financial-services repository routes handoffs to the Model Builder managed agent. When Model Builder is invoked from the `earnings-reviewer` agent or the `pitch-agent` agent, the calling agent's `handoff_request` is what the script routes to it. Model Builder is the template that builds DCF, LBO, 3-statement and comps models as a file artifact.